**How to handle both ends of a prospect call with Anthropic's sales plugin**

These steps use the sales plugin from Anthropic's knowledge-work-plugins repository on GitHub, which runs in Cowork or Claude Code.

1. **Research the prospect beforehand.** Type a request in plain language:

```
Research Acme Corp before my call tomorrow
```

The `account-research` skill returns a company overview, recent news, likely priorities and the company's fit against your ICP (ideal customer profile). It also checks whether the company already exists in your CRM.

2. **Consider connecting data enrichment.** This category of connector supplies company and contact data. The plugin's README names Clay, ZoomInfo, Apollo, Lusha and Crunchbase as examples.

3. **Run the summary skill once the call is over.** Call it by name:

```
/sales:call-summary
```

4. **Give it the conversation.** Paste your notes or the transcript. If a call recorder is connected, you can name the call instead. Call recorder connectors provide transcripts and call history, and the listed examples are Gong, Fireflies, Zoom and Otter.ai.

5. **Review the four outputs.** You receive a summary, a draft of the follow-up email, a team summary and a set of proposed CRM updates.

6. **Decide what goes ahead.** The README says of this workflow: "Nothing is written to the CRM or sent until you say so."

For the full list of included servers and for other options, open the plugin's CONNECTORS.md file.